**Q: Our incident-response script signs out Claude Enterprise members using an Admin API key made by someone who's leaving next month. Will the script break when they go?**

Their departure won't break it. An Enterprise Admin API key with the `write:members` scope keeps working after the person who created it leaves the organization, and also after they change role. Your script can go on calling `POST /v1/organizations/users/{user_id}/sign_out`, the beta endpoint that signs a member out of Claude on every browser and device.

The same fact matters in the other direction: the creator leaving doesn't stop the key. If you want it stopped, delete it, after which sign-out requests made with it return 401.